**Ingesting GCS files into a BigQuery table**

Files in GCS reach a BigQuery table through a job that names them in `sourceUris` (as `gs://...` URIs) and names the target in `destinationTable`. Five formats are available for `sourceFormat`: `PARQUET`, `AVRO`, `ORC`, `CSV` and `NEWLINE_DELIMITED_JSON`. Further key fields are `schema`, `autodetect`, `skipLeadingRows`, `fieldDelimiter` and `writeDisposition`. According to the bigquery-api skill in Anthropic's claude-tag-plugins repository, each job carries exactly one configuration type, so this one omits `configuration.query`, `.extract` and `.copy` and sets only `configuration.load`.